**Must `CacheControl` always be attached to an individual content block?**

*I've used Claude's prompt caching from Go for a while, and my understanding is that the marker lives on blocks only. My helper code walks each request to find the end and tag it. Still necessary?*

No, block-level placement is one of two options. In the Claude Go SDK, `anthropic.MessageNewParams` has its own top-level `CacheControl` field. Set that, and the cache marker is placed automatically on the last cacheable block of the request, which is the job your helper does by hand.

Setting `CacheControl` on a specific block remains available for when you want to choose the position yourself, for example on the last `TextBlockParam` in `System` to cache the tools and system prompt together.